**With sandboxing on in Claude Code, my build tool needs to save output outside the repo. Is there a setting for that, and is any location a bad idea?**

Use `sandbox.filesystem.allowWrite`. Sandboxed commands can already write to the working directory, the per-user temp directory, and directories you've added through `--add-dir`, `/add-dir`, or `permissions.additionalDirectories`. This setting grants write access to further paths, which is what you want when a subprocess like `kubectl` or a build tool has to write beyond the project.

Keep three kinds of location off the list: directories on `$PATH`, system configuration, and shell startup files. Code that lands in those places can later run outside the sandbox.